**Self-check: error codes from a Keycloak realm for Claude Managed Agents**

These questions assume a Keycloak realm that accepts the workload authorization grants signed by a self-hosted Claude Managed Agents deployment, for one MCP server.

**1. The realm is fully configured. Can agents start using it?**
Not yet. The tests for accepting grants come first, and they include the tests that the deployment's operator runs.

**2. The operator's scope test adds a scope. Which one is it with Keycloak, and what must come back?**
The added scope is `roles`, and the result must be `invalid_scope`.

**3. Does Keycloak need a separate test with another audience?**
No. Temporarily changing the MCP server's URL in the mapper of every scope covers it.

**4. You edit the Custom audience mapping value on the deployment's client, and a test agent calls a tool. What should the session's deployment log contain?**
It should contain an `answer` of `invalid_grant`.

**5. The `jwt-claim-enforcer` executor normally requires the `platform` claim. You swap the name for `platform_test`. What is the expected `answer`?**
The log must show `invalid_request`, because the test uses a claim name that grants don't carry.

**6. The expected error appeared. Is that test finished?**
Two things remain. Undo the change, then repeat the identical call, which has to work.

**7. Which changes in the grants themselves break them at Keycloak?**
A new `sub` or a new `platform` value does. Keycloak links each agent's user to the grant's `sub`, and a client profile limits `platform` to `managed_agents`. Grants fail until the links or the profile are updated, so the operator should give notice ahead of an upgrade.